**You have 2 minutes to look for the test call**

Timing matters when verifying a Claude Enterprise MCP tunnel on Kubernetes. A member has just asked Claude to use a connector's tool, and you should pull the proxy log within 2 minutes, matching the `--since=2m` window in this command:

```bash
kubectl -n mcp-tunnel logs -l app.kubernetes.io/component=gateway \
  -c mcp-proxy --prefix --tail=-1 --since=2m | grep "request completed"
```

Scan the output for the connector's hostname, which sits in `request_host`. On that same line, the code that your MCP server answered with is recorded in `status`.